Nadia, an event planner, wants to try a few silly names for the office party without the exchange turning up later among her client work in the sidebar. IT announced that such conversations are now possible, but she has searched the message box and can't find how to begin one.

She is looking for an incognito chat in Claude Desktop on third-party platforms (3P), a chat that stays out of her history and search and in which Claude doesn't use memory. To start one, she goes to the home screen and selects **Use incognito**, the ghost icon at the top right.

This works in Claude Desktop 20.10192.0 or later, once the administrator has set `incognitoChatsEnabled` to `true`. That key is off by default. Nadia copies out any name she likes, because the app deletes the chat when it quits or restarts.